A developer scripting a valuation workbook inside Excel joins eight cells into one banner, writes the title, and gets `InvalidArgument: The number of rows or columns in the input array doesn't match the size or dimensions of the range`.

The dcf-model skill in Anthropic's financial-services repository explains the cause. After `.merge()`, Office JS still reports the range's original dimensions, so setting `.values` passes a 1×1 array to a 1×8 range and fails. The fix is to write the value to the top-left cell alone, then merge and format the full range:

```js
ws.getRange("A7").values = [["MARKET DATA & KEY INPUTS"]];
const hdr = ws.getRange("A7:H7");
hdr.merge();
hdr.format.fill.color = "#1F4E79";
hdr.format.font.bold = true;
hdr.format.font.color = "#FFFFFF";
```

The skill applies this order to every merged section header in the DCF, from market data through the sensitivity tables.